**Q: Before I block this Claude-Agent traffic on our site, who would actually notice? I don't want to break something without realizing it.**

Your own users could. Claude-Agent traffic comes from Anthropic-hosted browsers that some Claude products, including Claude Duet, operate to complete tasks at a user's direction, which is called agentic browser use. Your choice to allow or disallow it controls whether your users can ask Claude services that rely on this kind of browser to complete tasks on your website. Allow it, and they can hand those tasks to such services. Disallow it, and they can't do so on your site. The decision is separate from your preferences for Anthropic's crawlers and fetchers, such as ClaudeBot.